Strategic Fit Analysis, in the Corporate Development tear sheet defined by S&P Global's tear-sheet skill (anthropics/financial-services), is organized into three buckets: Customer Overlap, Technology / Product Complement, and Competitive Displacement. Every bucket has to contain analytical reasoning about what an overlap or complement means for acquiring the target company. The skill's reference rejects plain name lists and calls an entry such as "Customers: Microsoft, JPMorgan, Google" useless when it comes without context.